`proxy()` on `AnthropicOkHttpClient.builder()` sets a proxy in code for the Anthropic Java SDK client. It takes a `java.net.Proxy` object that carries the proxy's hostname and port. A client built without this call follows the JVM's proxy settings, for example `-Dhttps.proxyHost`.

```java
import com.anthropic.client.AnthropicClient;
import com.anthropic.client.okhttp.AnthropicOkHttpClient;
import java.net.InetSocketAddress;
import java.net.Proxy;

AnthropicClient client = AnthropicOkHttpClient.builder()
    .fromEnv()
    .proxy(new Proxy(Proxy.Type.HTTP, new InetSocketAddress("proxy.example.com", 8080)))
    .build();
```